**Do I need two separate Claude Tag Bundles if Claude should edit our app code but leave the docs repo untouched?**

One Bundle covers both. A Claude Tag Bundle, which gives Claude GitHub access wherever it's attached in Slack, holds two repository lists: a write access list and a read-only list. Put the app's repository on the first and the documentation repository on the second. Write access includes reading, so the app's repository needs only its one entry.

The Claude Tag API (beta, Claude Enterprise organizations only) returns the write access list as `repositories` and the read-only list as `read_only_repositories`. One caveat applies to the docs repo: Claude can still write to it in any channel where another Bundle grants write access.